Files that vanish from a session's `/workspace` directory after a quiet period in self-hosted Claude Managed Agents point to a timed deletion feature. Sessions that sit unused for a set time have those files removed. After you restore a database backup, whatever the release, the deletion can reach files that are still wanted, and the same is true on release 0.17.x or earlier. The feature responsible is called idle cleanup.